A home-renovation planner has customer conversations in progress on Claude Opus 5.5. The migration to Claude Opus 5.6 involves a changed tool definition, and the developer sees no way to apply it to those open threads without altering their history.

On Claude Opus 5.6, the prefix check verifies that the `system` prompt, `tools` and messages before a returned thinking block are unchanged. When a running conversation already has a failing edit, or needs one, two routes exist:

1. Finish the conversation on the current model, here Claude Opus 5.5, without the migration changes.
2. Have the API drop the failing thinking blocks. Each remaining request sends the header `anthropic-beta: thinking-binding-controls-2026-08-01` and sets `block_binding` to `{"prefix_mismatch_behavior": "drop_block"}` inside `thinking`.

The second route lets requests succeed without the reasoning in those blocks, and it is a stopgap because dropping blocks can raise output tokens.